**Required or optional for a field that's sometimes absent?**

*I'm extracting contacts from emails with a JSON schema. Some emails have no phone number. Required or optional for `phone`?*

Make it required, and allow `null`. With Claude structured outputs, each of the simpler choices has a risk on supported models such as `claude-opus-5-6`:

- **Required without `null`:** when an email has no number, Claude might make one up.
- **Optional:** Claude might skip the property even when the email does contain a number.

Keeping `phone` in the schema's `required` list while permitting `null` addresses both problems. The property has to appear in the output, and Claude has a valid way to say that the input holds no value. Apply this to any property for which your input might lack a value.